**My Managed Agents session is already running. Can I still give it another file from Go?**

Yes. In the Anthropic Go SDK, files and similar attachments on a Managed Agents session (beta) are called resources, and `client.Beta.Sessions.Resources.Add` attaches one to an open session. Upload the file first with `client.Beta.Files.Upload`, then pass its ID:

```go
resource, err := client.Beta.Sessions.Resources.Add(ctx, session.ID, anthropic.BetaSessionResourceAddParams{
    BetaManagedAgentsFileResourceParams: anthropic.BetaManagedAgentsFileResourceParams{
        FileID: file.ID,
    },
})
if err != nil {
    panic(err)
}
fmt.Println(resource.ID) // "sesrsc_01ABC..."
```

The session ID is the positional argument, and the file ID sits inside the nested `BetaManagedAgentsFileResourceParams` field. What comes back in `resource.ID` is a session resource ID beginning with `sesrsc_`. Keep it if you plan to detach the file later, since detaching takes the resource ID.